Access Transparency affects how a platform can serve end customers who don't have Enterprise Frontier Safeguards (EFS). If it is turned on for the workspace without EFS, or for the platform's whole organization, Anthropic can refuse those customers' requests, since their user profiles aren't approved. The platform should ask its Anthropic account team how to serve these customers, and should do so before it sends the requests.